**Q: What's the least-effort way to turn on prompt caching for a multi-turn Claude conversation?**

Automatic caching. You set one top-level `cache_control` field on the request instead of marking content yourself. Claude Platform then places the cache breakpoint, the point that marks where the cached prompt prefix ends, on the last cacheable block. As the conversation gains turns, the breakpoint moves forward with it.

If you want to choose exactly what is cached, explicit cache breakpoints are the other option: there you put `cache_control` on individual content blocks. For a chat history that simply keeps growing, the single top-level field does the placement for you.